**Seeing complete API traffic in OpenTelemetry logs**

When debugging called for the entire content of what Claude Code sent to the API and received in return, version 2.1.111 (April 16, 2026) provided a way to get it. Complete request and response bodies could be written out as log events through OpenTelemetry. The switch for this was an environment variable named `OTEL_LOG_RAW_API_BODIES`, introduced in that release as a debugging aid.